**Q: My Claude Tag workspace update failed. The HTTP status alone doesn't tell me much, so where do I find the specific reason?**

Read `error.details.error_code` in the response body. For the Claude API's beta Update Slack Workspace endpoint (`POST /v1/organizations/claude_tag/slack_workspaces/{id}`), that value identifies the endpoint's specific errors. It matters because several codes share one status: `api_key_scope_missing` and `claude_tag_writes_not_enabled`, for instance, both arrive with HTTP 403. The endpoint's specific codes come with status 403, 404 or 409. Like any method, it can also return the Claude API's general HTTP errors, so your error handling should cover those as well as the endpoint-specific codes.